A new hire has to explain at standup what happens between launching the demo and an agent running its first command. In the claude-quickstarts NVIDIA OpenShell demo, two host scripts do the work.

`start.sh` confirms that the OpenShell gateway answers, builds the image, and then execs the poller:

```sh
ant beta:worker poll --on-work on-work.sh
```

It takes the environment ID from `claude-lock.json` and the environment key from `.env`.

`on-work.sh` runs once for every work item the poller claims. It pulls the session token out of the item's `secret`, creates the session's sandbox or restarts it, and pipes the token to `ant beta:worker run` inside. When that worker exits, the script stops the sandbox. An item that carries no token is refused.